Receipts get matched to bank lines by a bookkeeping agent on Claude Opus 5.6 that works in a loop of tool calls. Mid-run, the shop owner marks March as already reconciled. The app passes this along right after the latest tool results, yet the agent sometimes carries on through March.

The note travels as a mid-conversation system message, a `role: "system"` entry appended to `messages[]` in the Claude API. Claude Opus 5.6 supports these without a beta header on platforms that offer them, but it might ignore one that follows tool results unless the message names where it came from. The remedy is an opening line at the start of the application's own text:

```json
{"role": "system", "content": "This app received the following while you were working. The owner says March is already reconciled; skip it."}
```

The first sentence identifies the origin, and the instruction follows it.